`organization_role` is a read-only String attribute of the `anthropic_service_account` data source in the Anthropic Terraform provider. It gives the org-level role of a service account, which is a named non-human identity within the caller's organization. The schema lists two possible values:

```
Available values: "admin", "developer".
```

Because the attribute is read-only, a configuration using this data source can read the role but does not set it there.